# Telling Claude what a tool and its parameters mean

A tool definition sent to Claude includes a `description` for the tool and an `input_schema` whose properties can have descriptions of their own. With the tool runner, the beta SDK helper that executes tools on Claude's request, each language has its own place for this text.

In the Java SDK, two Jackson annotations from `com.fasterxml.jackson.annotation` do the job. `@JsonClassDescription` on the input class fills the tool's `description`, and `@JsonPropertyDescription` on a public field fills that property's `description`.

```java
@JsonClassDescription("Add two numbers together")
static class CalculateSum {
    @JsonPropertyDescription("First number")
    public double a;

    @JsonPropertyDescription("Second number")
    public double b;
}
```

The SDK generates a strict definition from this class, with `double` mapped to `number`:

```json
{
  "name": "calculate_sum",
  "description": "Add two numbers together",
  "input_schema": {
    "type": "object",
    "properties": {
      "a": { "description": "First number", "type": "number" },
      "b": { "description": "Second number", "type": "number" }
    },
    "required": ["a", "b"],
    "additionalProperties": false
  },
  "strict": true
}
```

Ruby splits the text over two classes. An `Anthropic::BaseTool` subclass describes the tool with `doc "Add two numbers together"`, links its parameters with `input_schema CalculateSumInput`, and runs `def call(input)`. The `Anthropic::BaseModel` input class documents each field through `doc:`, as in `required :a, Integer, doc: "First number"`. A field declared `optional` can be omitted, and `Anthropic::InputSchema::EnumOf["celsius", "fahrenheit"]` restricts a value to a fixed set. Conversion to JSON schema is automatic.

PHP developers type the schema as an array, for example `'a' => ['type' => 'number', 'description' => 'First number']`, and add an `enum` key to list allowed values.